The founders of a subtitle-generation service want a monthly slide with two parts: what Claude cost them, and how their engineers are getting on with Claude Code. Their developer expects to request a separate credential for each data source.

One Console Admin API key is enough. This key manages the Claude Console organization it was created in, has no scopes to choose, and can call three reporting APIs:

| API | What it reports |
| --- | --- |
| Usage and Cost Analytics API | Token usage and cost |
| Usage and Cost API (legacy) | Usage and cost |
| Claude Code Analytics API | Claude Code productivity |

The spending half of the slide can come from the Usage and Cost Analytics API, and the engineering half from the Claude Code Analytics API. The lack of scopes also means this reporting key can manage the whole organization.